Every time Devin, a wedding photographer, reorganized his client folders, he went back into Claude Desktop and connected each one to its cloud session again by hand. He had learned that Claude loses track of a connected folder once it has a new name or a new place, because Claude reaches the folder by its location.

On his Mac, that chore is often unnecessary. With macOS 14 or later, Claude Desktop can find a renamed or moved folder at its new location and ask whether to keep it connected to the session. If Devin clicks **Keep connected**, he doesn't have to connect the folder again.

The app version matters too. For cloud sessions that Anthropic hosts, the prompt needs Claude Desktop 6.6395.0 or later, and sessions hosted on an organization's own servers need a newer version. Windows, Linux, and macOS 13 or earlier don't get the prompt.